**I wrote code against an early preview of adding and removing Claude tools between turns. Can I keep the old header and blocks?**

You should migrate: the beta header and the block shapes from earlier previews are both deprecated. Mid-conversation tool changes on the Claude API now use either `inline-tools-2026-09-15` or `mid-conversation-tool-changes-2026-07-01`, with `tool_addition` and `tool_removal` blocks on a `system` message appended to `messages[]`. A removal in Python looks like this:

```python
{"role": "system", "content": [
    {"type": "tool_removal", "tool": {"type": "tool_reference", "name": "get_weather"}},
]}
```

It must sit immediately before an assistant message or last in `messages`. The inline header works by value (full definition) or by reference (name); the July header works by reference only and is the only one on Bedrock Mantle and Vertex. Claude Opus 5.6 supports the feature; Claude Sonnet 5 does not.